Everything at a drone-survey reporting company is provisioned by pipeline, so an engineer set aside an afternoon to script two more tasks: creating a project area for a new product line and connecting the company's own encryption key. The company runs on Claude Models on Google Cloud (Anthropic managed).

On this platform, both tasks belong in the Claude Console. Most Admin API endpoints are not offered there, and Admin API keys don't work. Workspaces are managed in the Console, and customer-managed encryption keys (CMEK) are registered, verified and attached there as well. The engineer can record them as Console steps in the launch checklist.

Reporting can still be scripted. The usage and cost analytics endpoints (beta) and the legacy usage report, `GET /v1/organizations/usage_report/messages`, go through the organization-level base URL with Google Cloud credentials and `roles/claude.admin`.